**Who on our account is allowed to see usage analytics? I'm an Admin on our Enterprise plan and can't find any spend numbers.**

That is expected for your role. Usage analytics on Claude Team and Enterprise plans let an organization follow team activity, feature adoption and spend from the admin dashboard, and export detailed reports for its own analysis. On a Team plan, Owners and Primary Owners have access. On an Enterprise plan, Owners, Primary Owners and Admins have access, with one limit: Enterprise Admins can view all analytics except Spend. To get spend figures, ask an Owner or the Primary Owner of your Enterprise organization, since those roles can see them.